**Q: Our repo gets comments from random outside accounts. PR Steward never sees those, right?**

That's only partly true. PR Steward is the agent that works on your team's open GitHub pull requests. In an Anthropic-hosted environment, Anthropic's service sends a session the comments and reviews from three groups: the pull request's author, people with write access to the repository, and bots. A comment from someone outside those groups isn't part of what the service sends. There is a second path, though. When the session reads the pull request directly, it can also see what anyone else wrote there. Don't assume that an outsider's comment is hidden from PR Steward just because the service doesn't forward it.